An unexpected line at Claude Code startup, such as `is set, so dangerous rm commands can run without a prompt` or `has no effect in this session`, refers to a variable defined somewhere in your launch environment. If you didn't set it, track down the definition, with your shell profile as one place to look, and delete it. The name to search for is `CLAUDE_CODE_EVEN_MORE_DANGEROUSLY_SKIP_PERMISSIONS`, which in v2.1.311 or later turns off the safety prompt for critical-path removals in `bypassPermissions` mode and belongs only in isolated, disposable environments.